# Checklist: Your First Hour with the Claude Desktop App

The Claude desktop app brings the Claude chat onto your computer. Some items below need a paid plan or a Mac, as marked.

- [ ] **Try quick entry.** The app adds quick entry from anywhere. If you use a Mac, quick entry also lets you dictate and send screenshots.

- [ ] **Write your Instructions for Claude.** Open Settings and leave a short note that Claude will keep in mind in every conversation: who you are, what to assume, how to talk to you. An example is "I run a small bakery; assume no accounting background and keep explanations short." One setup covers all conversations.

- [ ] **Add a folder (paid plans).** Add folder, in the desktop app's + menu, gives Claude a whole folder to read from and save into. Use it when the alternative would be uploading files individually.

- [ ] **Capture a routine as a skill.** A skill is a set of saved instructions for work you always do the same way, and it can also hold a tone or format that you want on demand. On most paid plans, you can record yourself performing a task once in the desktop app and keep that as a skill.

- [ ] **Ask about anything unfamiliar.** Claude reads images, so a screenshot of any Claude screen with the question "what does this do?" works. You can also ask directly how a feature works.

- [ ] **Keep one rescue prompt handy.** When output falls flat, send: "Ask me questions about what I'm trying to do, then write me a better prompt."